# Code Review: A Hand-Built Tool Result Request for the Claude Messages API

A pull request adds the follow-up step of a tool call over raw HTTP. The first request offered `claude-opus-5-6` a `get_weather` tool, and the response held a tool call, a `tool_use` block with the `id` `toolu_abc123`. The proposed follow-up body is:

```json
{
  "model": "claude-opus-5-6",
  "max_tokens": 16000,
  "messages": [
    {"role": "assistant", "content": [
      {"type": "tool_result", "tool_use_id": "get_weather", "content": "72°F and sunny"}
    ]}
  ]
}
```

**Role.** A `tool_result` block, which returns a tool's output, belongs in the content array of a `user` message. Change `assistant` to `user`.

**Identifier.** The draft puts the tool's name in `tool_use_id`. That field must match the `id` of the `tool_use` block being answered, so the value is `toolu_abc123`.

**History.** The follow-up carries the whole conversation in sequence: the user's question, then the assistant message with its `text` and `tool_use` blocks, then the result.

**Tools.** The same top-level `tools` array from the first request goes in again. Its entry has a `name`, a `description` and an `input_schema` of type `object` with `properties` and a `required` list.

The corrected body reads:

```json
{
  "model": "claude-opus-5-6",
  "max_tokens": 16000,
  "tools": [{
    "name": "get_weather",
    "description": "Get current weather for a location",
    "input_schema": {
      "type": "object",
      "properties": {"location": {"type": "string", "description": "City name"}},
      "required": ["location"]
    }
  }],
  "messages": [
    {"role": "user", "content": "What is the weather in Paris?"},
    {"role": "assistant", "content": [
      {"type": "text", "text": "Let me check the weather."},
      {"type": "tool_use", "id": "toolu_abc123", "name": "get_weather", "input": {"location": "Paris"}}
    ]},
    {"role": "user", "content": [
      {"type": "tool_result", "tool_use_id": "toolu_abc123", "content": "72°F and sunny"}
    ]}
  ]
}
```

POST it to `https://api.anthropic.com/v1/messages` with `Content-Type: application/json`, `x-api-key: $ANTHROPIC_API_KEY` and `anthropic-version: 2026-10-21`, as in the first call.